**Decision guide: working with participants in the Zoom Video SDK for Web**

Participant handling is spread over three objects in the Zoom Video SDK for Web, according to the navigation guide in the Zoom plugin for Claude. They are the `VideoClient` (`client`), the `Participant` objects it returns, and the media `Stream` from `client.getMediaStream()`.

**If you need to find someone,** ask the client. `getAllUser()` returns every `Participant`, and `getCurrentUserInfo()` returns one. `getUser(userId)` and `getSessionHost()` may return `undefined`, so check their results. `getSessionInfo()` returns a `SessionInfo`.

**If you need a role check,** the client has `isHost()`, `isManager()` and `isOriginalHost()`, each returning a boolean.

**If you need to change a role, name or membership,** use the client's host controls: `makeHost(userId)`, `makeManager(userId)`, `revokeManager(userId)`, `removeUser(userId)`, `changeName(name, userId?)` and `reclaimHost()`.

**If you need a participant's state,** read the `Participant` fields. `userId` is a number and `displayName` is a string. `bVideoOn`, `muted`, `sharerOn`, `bShareAudioOn` and `isHost` are booleans. `audio` holds `''`, `'computer'` or `'phone'`.

**If you need to mute or unmute,** go to the stream: `muteAudio(userId?)`, `unmuteAudio(userId?)`, `muteAllAudio()`, `unmuteAllAudio()` and `isAudioMuted(userId?)`.

**If you need other audio controls,** they are on the stream as well. `startAudio(options?)` and `stopAudio()` turn audio on and off. Devices are covered by `getMicList()`, `getSpeakerList()`, `getActiveMicrophone()`, `getActiveSpeaker()`, `switchMicrophone(micId)` and `switchSpeaker(speakerId)`, and `enableBackgroundNoiseSuppression(enable)` completes the group.